**We broke our bucket's settings Tuesday afternoon, and Anthropic's failure webhook landed Wednesday morning. Is delivery backed up?**

That gap is normal. Anthropic checks customer-owned storage buckets once a day, and only that check starts the storage events, so an event can arrive a day or more after the bucket changed.

Measure from the check, not from your change. `external_storage.failed` usually arrives about 15 minutes after the check that fails. `external_storage.recovered` usually arrives within minutes of the next daily check that passes, so a fix made today may not be reported until tomorrow.

The event's `created_at` is when Anthropic first tried to send it, not when the check ran. For the check time, read the bucket's `status.last_checked_at`. These events are part of organization webhooks, in beta on the Claude API.